A car-repair shop's diagnostic assistant stores each chat in its own database and rebuilds the conversation for every API call. Before each turn, the backend also rewrites the instructions with the current parts stock. The developer wonders whether moving from Claude Fable 5.1 to Claude Fable 5.2 affects this habit.

It does. Claude Fable 5.2 runs a prefix check on each Messages API request, which catches edits to earlier turns. If code changes `system`, `tools`, or earlier messages mid-conversation, the thinking blocks (the model's reasoning) that already follow the change become invalid, and a later request that sends them back gets a 400 error. This backend builds the `messages` array itself and edits `system`, so it is exposed.

Had Claude Code, claude.ai, Claude Managed Agents, or the Claude Agent SDK been managing the history, nothing would change.